# Choosing upstreams for a Claude apps gateway

An upstream is the model endpoint to which a Claude apps gateway forwards prompts and completions from the Claude Code CLI. The upstreams you configure settle two separate questions.

## Who handles the prompts?

- **Claude API, Claude Platform on AWS, Claude Models on Google Cloud (Anthropic managed), or Microsoft Foundry:** Anthropic processes the requests.
- **Google Cloud's Agent Platform:** check the specific model, because some Claude models there require you to turn on sharing prompts and responses with Anthropic.
- **Agent Platform or Amazon Bedrock with a Covered Model,** such as a Claude Fable or Mythos model: at least 30 days of data retention is required by default.

## How is the outbound connection checked?

The gateway has a server-side request forgery (SSRF) guard, which stops its outbound requests from being steered to cloud metadata endpoints. How much of it applies depends on the provider.

- **`provider: anthropic`:** the full guard runs. It resolves DNS, blocks link-local and cloud-metadata addresses, blocks loopback and `0.0.0.0` by default, and pins the connection to the IP it resolved. RFC 1918 private ranges are allowed, since identity providers and telemetry collectors, which the same guard covers, commonly have private IPs.
- **Any other provider:** the check happens when the gateway loads its config. A `base_url` that names a blocked address or a metadata hostname is refused. From then on, the provider's SDK makes the connection, and no DNS check takes place.

A deployment with several upstreams should answer both questions for each one.